An invoice-processing service runs on Claude Haiku 4.5 with a fixed token allowance for reasoning. The developer now wants every request to end up calling his `record_invoice` function, with no option for the model to reply in plain text.

His reasoning setup rules that out. A fixed allowance is manual extended thinking, written `thinking: {"type": "enabled", "budget_tokens": N}`, and it is the only thinking mode Claude Haiku 4.5 offers. In this mode the Claude API supports just two values of `tool_choice`, the parameter that governs whether Claude calls tools: `{"type": "auto"}`, which is the default, and `{"type": "none"}`. Forced tool use, where the request obliges Claude to call a tool, is not available alongside it.

While manual extended thinking stays on, he has to leave `tool_choice` at `auto` or set it to `none`; he cannot combine the thinking budget with a mandatory call.